A sales engineer is about to tell a customer where a feature stands. His search turned up one note from yesterday and another from six weeks ago, and he wants to know how much the age of each should matter.

The knowledge-synthesis skill in Anthropic's enterprise-search plugin treats freshness, meaning how recent a result is, as one input to confidence, since not all results are equally trustworthy. Its scale has four steps. A result from today or yesterday gives high confidence for current state. One from this week gives good confidence. One from this month is moderate, because things may have changed. Anything older than a month is lower confidence and should be flagged as potentially outdated.

By that scale, yesterday's note supports high confidence about where the feature stands now, and Claude should flag the six-week-old note as potentially outdated.